**A new assistant for every click**

A language-tutoring site defines its grammar coach inside the handler for the "Start lesson" button. After a week, the developer notices that each lesson has left behind another copy of the same coach.

In Managed Agents on Claude Platform, an agent is persistent, reusable and versioned, so it is created once. The create call belongs in setup and never in the request path. With the Anthropic Python SDK (beta namespace), setup calls `client.beta.agents.create`, then stores the ID that comes back. Every lesson passes that stored ID to a new session:

```python
# Request path: IDs were stored during setup
session = client.beta.sessions.create(
    agent=stored_agent_id,
    environment_id=stored_environment_id,
    async_tools={"type": "enabled"},
)
```

The button handler now contains only `sessions.create`, and all lessons refer to the same coach.